Hypothetical performance, which the Claude for Financial Advisors SEC compliance checklist (rules as of July 2026) illustrates with backtests, projections and targets, is allowed in advertising only on three conditions. There must be (a) policies to ensure relevance to the audience's financial situation and objectives, (b) sufficient information to understand the criteria and assumptions, and (c) information on risks and limitations. The checklist adds that hypothetical performance is generally prohibited for mass audiences.